A subagent defined in code with the TypeScript Agent SDK gets the full set of tools available to subagents unless you choose its tools yourself. You choose them by listing tool names in the `tools` array of its `AgentDefinition`, the configuration type for such a subagent. If what you want is a skill already present in the agent's context, use the `skills` array of skill names instead. This agent preloads a skill named `release-notes` and, having no `tools` field, inherits every subagent tool:

```typescript
const agent: AgentDefinition = {
  description: "Use for drafting release notes",
  prompt: "You draft release notes.",
  skills: ["release-notes"]
};
```